Claude Haiku 3.5 had its deprecation announced by Anthropic on December 19, 2025. Retirement followed on February 19, 2026, when requests to `claude-3-5-haiku-20241022` on the Claude API began returning an error. At that point the model remained available on Amazon Bedrock and Google Cloud, and Anthropic recommended upgrading to Claude Haiku 4.5.